**Q: My understanding is that Metaview's application-review system uses criteria fixed at the start, and gets rebuilt when recruiters want something different. Correct?**

No, that is the approach Metaview set its own system against. In the Code with Claude session "How Metaview built self-improving prompts for application review," the company said that most evaluation systems define their criteria upfront and are rebuilt each time preferences change. Metaview said it built a different kind of evaluation system for reviewing applications, one that "learns from every decision recruiters make and evolves with them." By the company's account, the recruiters' decisions are what the system learns from. Both statements, the characterization of most other systems and the description of its own, are Metaview's claims.